**Q: I'm writing a parser for the success response from updating a Managed Agents memory on Amazon Bedrock. Which fields come back?**

A 200 response from the Update a Memory endpoint, in the beta Managed Agents memory store API on Amazon Bedrock, is a `BetaManagedAgentsMemory` object with ten fields: `id`, `content_sha256`, `content_size_bytes`, `created_at`, `memory_store_id`, `memory_version_id`, `path`, `type`, `updated_at` and `content`. The `type` value is `"memory"`. With placeholder values, the shape is:

```json
{
  "id": "id",
  "content_sha256": "content_sha256",
  "content_size_bytes": 0,
  "created_at": "2019-12-27T18:11:19.117Z",
  "memory_store_id": "memory_store_id",
  "memory_version_id": "memory_version_id",
  "path": "path",
  "type": "memory",
  "updated_at": "2019-12-27T18:11:19.117Z",
  "content": "content"
}
```

Make your parser accept `null` for `content`. Updates default to `view=basic`, and in that view the field is `null`.